**Resumable Messages: seven platforms, all in beta**

Resumable Messages, which lets a Claude request pause, has beta status on every platform that offers it.

| Platform | Restriction |
| --- | --- |
| Claude API | None listed |
| Amazon Bedrock | Not in AWS GovCloud |
| Amazon Bedrock (bedrock-runtime) | InvokeModel only, not Converse; not in AWS GovCloud |
| Claude Platform on AWS | None listed |
| Claude Models on Google Cloud (Anthropic managed) | None listed |
| Claude Models on Google Cloud (Google managed) | None listed |
| Microsoft Foundry | None listed |